**Q: Why does Anthropic's Small Business plugin write `GBP 1,240` instead of using a pound sign?**

The plugin's currency and locale rule requires an ISO currency code prefix on every amount a skill emits, and bans a bare `$`, `£` or `€`. It gives two reasons: a bare symbol is ambiguous across four dollar currencies, and it renders wrong in a mono column.

The code stays on abbreviated figures too, as in `GBP 43k` or `AUD 1.2m`. Spreadsheets follow the same approach, with this number format:

```
"GBP "#,##0.00
```

in place of this one:

```
$#,##0.00
```

Negative values are still shown in red.